**Asking follow-up questions that depend on earlier turns (Python Agent SDK)**

A follow-up like "What's the population of that city?" only makes sense if the earlier "What's the capital of France?" is still in context. In the Python Agent SDK, that continuity comes from keeping both questions in one session. Open a single `ClaudeSDKClient` with `async with`, send every turn through `client.query()` inside that same block, and read each answer with a separate `receive_response()` loop.

```python
import asyncio
from claude_agent_sdk import ClaudeSDKClient


async def main():
    async with ClaudeSDKClient() as client:
        for question in [
            "What's the capital of France?",
            "What's the population of that city?",
            "What are some famous landmarks there?",
        ]:
            await client.query(question)
            async for message in client.receive_response():
                print(message)


asyncio.run(main())
```